An auto-incrementing row number identifies each entry in the decision log at a bakery franchise, where a small service approves or refuses staff requests to Claude. The maintainer notices that the number says nothing about which delivery a row belongs to.

That service is an AI security server for Inference hooks, which only Claude Enterprise organizations can use: Anthropic posts each governed request to it and gets back an allow or deny verdict. Verdict records should be keyed on the `webhook-id` header, which is unique for each delivery. When a connection attempt fails, Anthropic retries once with the same `webhook-id`, so the retry maps to the same key as the original attempt. In the Python handler:

```python
key = self.headers.get("webhook-id")
verdict_records[key] = verdict  # the franchise's own store
```

Each record should also hold the `reference_id` that the server returned with the verdict.